**`notifications/resources/updated` (MCP 2026-07-28)**

`notifications/resources/updated`, whose schema type is `ResourceUpdatedNotification`, is sent from server to client in the Model Context Protocol (MCP) 2026-07-28 specification. It informs the client that a resource has changed and may need to be read again. The server sends it only for resources the client opted in to, and the opt-in is the `resourceSubscriptions` field of a `subscriptions/listen` request. Resources the client did not opt in to produce no such notification.